**Gathering evidence in the breakdown-diagnosis skill**

Anthropic's Claude for Manufacturing plugin includes a skill, breakdown-diagnosis, that guides Claude through working out why a machine has stopped. Its early steps collect evidence before any cause is ranked.

The first record is the event itself: which asset failed, when it went down, what fault codes it is showing, and the symptom as the technician describes it. Claude is told to keep the technician's wording and not to turn a symptom into a cause at this stage.

Sensor data comes next, as a window covering a configurable period before the failure. The skill directs attention to excursions, trends and step changes as well as threshold breaches. It gives the case of a vibration reading that rose for six hours and never crossed its alarm limit, which it calls "a bearing failing in plain sight."

Maintenance history is weighted by how recent a record is and how closely its symptom resembles the present one. The search starts with the failed asset and then extends to siblings, meaning other assets of the same model, so a new machine without any history still has something to draw on. The skill rates the free-text close-out notes that technicians write on work orders as the highest-value input here and the least used anywhere.

Photos and the manual complete the set. In technicians' photos Claude looks for visible damage, leaks, wear, part numbers on the failed component and readings on the machine's own display. It describes what can be seen and never asserts a diagnosis from an unclear image. The fault code and symptom are then matched to the manufacturer's troubleshooting tree, with the page cited. A tolerance stated by the manufacturer, the skill holds, beats an inference.